Events have been flowing into a craft brewery group's internal portal for months, fetched with an Admin API key. The next feature is a page listing Claude groups and their shared projects, and the developer assumes the existing secret will stretch that far.

A different credential is required. In the Compliance API, only three areas work without a Compliance Access Key. The Activity Feed accepts any key with the `read:compliance_activities` scope. The Safety Case endpoints accept some Compliance Access Keys and Console Admin API keys. Reading a flagged message takes an access token instead of a key.

Every remaining endpoint requires a Compliance Access Key carrying the relevant scope. That includes the directory endpoints (organizations, users, roles, groups) and the content endpoints (chats, files, projects, project attachments, sessions), so the Admin API key reaches neither. The new page needs a suitably scoped Compliance Access Key, and project data exists for Claude Enterprise only.